Priya wrote a deployment helper for her team and packaged it as a skill for Claude Code. Bundled inside was a small rule that waved through the commands the helper needed. After an update, those approvals stopped counting for teammates who let Claude Code check actions automatically.

The cause is a change to auto mode. Claude Code 2.1.345 (December 10, 2026) changed auto mode to ignore approvals from hooks of skills, commands and agents. Priya's rule is such a hook, because it lives in a skill. Hooks in two other places can still approve: the user's settings, and plugins. To keep the approval working in auto mode, she should move the hook out of the skill and into settings or into a plugin. Moving it to a custom command or an agent would not help.